One model stands apart in what the default computer use definition costs: Claude Sonnet 5 is charged about 4,590 input tokens, while the other supported models are charged about 4,520. Both figures describe this entry, with no members turned off:

```json
{"type": "computer_toolset_20260801"}
```

Either total shrinks by about 410 tokens if Claude doesn't need to inspect screen regions at full resolution. The saving comes from adding `"configs": {"zoom": {"enabled": false}}`, which disables the `zoom` member.